**Giving one batched request a system prompt**

Suppose a request in a Message Batch should be framed by the instruction "You are a helpful science teacher." With the Message Batches API, that system prompt is set within the request itself, next to the `model`, `max_tokens` and `messages` entries of its `params`. The key to use is `system`. This Python call, made through the Anthropic SDK's `client.beta` namespace, submits a batch containing such a request.

```python
import anthropic

client = anthropic.Anthropic()
params = {
    "model": "claude-sonnet-5-5",
    "max_tokens": 1024,
    "system": "You are a helpful science teacher.",
    "messages": [{"role": "user", "content": "Explain gravity to a 5-year-old."}],
}
response = client.beta.messages.batches.create(
    requests=[{"custom_id": "system-prompt", "params": params}]
)
```